**I maintain a couple of repos and I'm wary of anything that posts on its own. Does the review-issue command in claude-cookbooks comment or close issues without checking with me?**

Its instructions put your approval first. In `.claude/commands/review-issue.md` in anthropics/claude-cookbooks, Claude presents its review to the user in six parts: Issue Summary, Classification, Validity Check (whether the issue is valid or actionable, if checked), Suggested Response (the draft comment), Suggested Labels and Suggested Action (comment, close or something else). Claude then uses the AskUserQuestion tool to ask whether to post the drafted response, whether to add the suggested labels and whether to close the issue if appropriate. The final step, taking action, happens only based on that approval.